**I want my approval prompt to say which desktop action is about to run. Where does the callback find that?**

Read `ctx.member`, which holds the tool's name. In the TypeScript SDK's beta computer toolset, you pass the `confirm` callback when constructing your driver:

```typescript
const desktop = new MyDesktop(display, {
  confirm: (ctx) => askUser(`Allow the "${ctx.member}" tool?`)
});
```

`MyDesktop` is your subclass of `BetaAbstractComputerToolset20260801`, `display` is your desktop wrapper, and `askUser` is your function that asks a person. This version asks before every call the driver runs.

For a driver implementing `type`, `key` or `hold_key`, `confirm` is required: without it the constructor raises a configuration error, unless `configs` turns those tools off. Read the computer toolset's safety steps, which start with isolating the desktop, before running on anything but a throwaway machine.